An engineering manager lets her team run long Claude Code sessions without approving each command. She wonders whether work handed off to helper agents escapes the checks applied to the main conversation, and she has been rereading every helper's summary to be sure.

Her team uses auto mode, in which a background classifier reviews commands and protected-directory writes. When the main conversation is in auto mode, subagents run in auto mode too, and Claude Code ignores their `permissionMode` field. The classifier evaluates each subagent's tool calls with the main conversation's block and allow rules.

A second check happens at the end. When a subagent that Claude started with the Agent tool finishes, the classifier reviews its work and its final report before the report is delivered. That closing review doesn't run for agent team teammates.